**Choosing an AWS route to Claude: a decision guide**

Teams that work in AWS have two distinct offerings to compare, and the names are easy to confuse.

*Claude Platform on AWS* launched on May 11, 2026. It runs the Claude API on infrastructure that Anthropic manages, while you reach it through AWS, pay through AWS billing and authenticate with IAM. Its native AWS endpoints cover the full Messages API, the Files API, the Message Batches API, Claude Managed Agents, Agent Skills, code execution and tool use. Pick it when you want that range of features with AWS handling the bill and the sign-in.

*Claude in Amazon Bedrock* opened to every Amazon Bedrock customer on April 16, 2026. At that opening, Claude Opus 4.7 and Claude Haiku 4.5 were offered self-serve from the Bedrock console. Requests go to the Messages API endpoint at `/anthropic/v1/messages`, and the service covered 27 AWS regions with both global and regional endpoints. Consider it when you already use Bedrock and want to start sending Messages API requests from there.

A third need sounds similar but is purely about authentication. Suppose your code runs under an AWS IAM identity and calls the Claude API, and you want to stop storing a long-lived static API key. *Workload Identity Federation*, launched on May 4, 2026, addresses that case. The workload proves who it is with short-lived OIDC tokens from your own identity provider, and AWS IAM is one of the supported providers. You set up issuers and federation rules in the Claude Console, after which the SDK exchanges and refreshes tokens for you.